What a quote starts from decides how its model is obtained in Claude for Manufacturing. A customer's STEP file is imported, on a route that is unverified (C1). A prior part's model is adapted with the open, apply and save-as-new mechanism in `adapt-prior-model.md` (B). Text specs (A) or a drawing (C2) lead to an estimating model built from scratch in a new document. These four lettered paths make up the design step, step 7, of the `rfq-to-quote` skill.